How can a Java batch request to Claude ask for `.maxTokens(300000L)`? A cap of 300,000 is available as a beta for the Message Batches API, which runs Messages API requests asynchronously, and only on models that support it; Claude Opus 5.6 and Claude Sonnet 5.6 do not. The batch goes through `client.beta().messages().batches()`, and the exact name to hand to `.addBeta(...)` on the outer builder is `output-300k-2026-03-24`.

```java
BatchCreateParams params = BatchCreateParams.builder()
    .addBeta("output-300k-2026-03-24")
    .addRequest(request) // built for a supported model
    .build();
```

`BatchCreateParams` is imported from `com.anthropic.models.beta.messages.batches` in this case.